**My impression is that AI surprises have been arriving more often in recent years. Did Epic's R&D head see it that way too?**

Yes. In his conversation with Anthropic's Jonathan Dahlberg at "The Briefing: Enterprise Agents", Seth Hain, SVP of R&D at Epic, described the moments of surprise that come when you use AI personally and realize what it can now do. He said that over the last five or six years those moments had started coming faster and faster, building on each other. He pointed to improvement on two fronts: the core models, and the agentic tooling, which he described as the layer above the models. Because Epic let everyone explore AI, he said, everyone at the company saw this happen.